Claude Motion is a kind of Claude artifact, in beta, included on the Team and Enterprise plans. Artifacts are pieces of work Claude builds in a panel beside the conversation, each with its own page and link. On these two plans an owner of the organization decides which artifact kinds members can use, and that decision covers Claude Motion as well.